An operations lead at a landscaping company invited a seasonal coordinator to the company's Claude Team plan, and the coordinator then took a different job before accepting. The lead wants the offer withdrawn. It matters because on Claude Team and Enterprise plans an invitation that hasn't been accepted yet, called a pending invitation, occupies an available seat from the moment it is sent.

Revoking the invite is done from the member list. As an Admin, the lead goes to Organization settings > Members, clicks the "Pending" tab, locates the coordinator's entry, and selects "Remove from team." The label reads like the one for removing an active member, but on the "Pending" tab it is how an outstanding invitation gets revoked. Enterprise plan admins follow the same steps.